A `requires_action` stop reason on an `idle` session, seen after a custom tool call in self-hosted Claude Managed Agents (beta), points to one of two causes. The first is that the call needs your tool confirmation. The second is that nothing serves the tool: neither a worker (the process that claims and runs session work on your host) nor a client handles it. Troubleshooting means finding out which of the two applies.